The Resend connector, an MCP server listed in the Claude marketplace, supports seven operations on email templates: create, list, get, update, publish, duplicate and remove. It can also compose template content, and it supports placeholders written as a name inside triple curly braces:

```
{{{VARIABLE}}}
```

The template-related tools named in its listing include `create-template`, `compose-template` and `duplicate-template`.